A site reliability engineer opens her first trace from Claude for Outlook and wants to know which entry is the user's request, and why some tool calls hang under a different parent than others.

When Claude for M365 sends to a custom OpenTelemetry collector, which is available to Claude Enterprise organizations and direct-provider deployments, each user turn produces up to six span types: `agent.query`, `agent.stream`, `agent.compaction`, `agent.tool_execution`, `agent.subagent_stream` and `file.upload`.

`agent.query` is the root, one per turn, and holds the prompt. Its children are `agent.stream` and `agent.compaction`. An `agent.tool_execution` span is a child of `agent.stream`, or of `agent.query` when the tool starts after its model call has ended. That rule explains the two parents she saw, and queries that walk the tree should allow for both. A PowerPoint slide worker's tool calls sit under `delegate_slides` instead, and `file.upload` arrives as a separate root span.